# Migration Note: Moving a Java Service from Amazon Bedrock to Claude Platform on AWS

Both routes run on AWS, but the Anthropic Java SDK treats them as separate platforms with separate artifacts. A backend is the platform-specific `Backend` object that the SDK's client uses to reach a cloud platform, and the migration replaces it.

**Starting point.** The service depends on `com.anthropic:anthropic-java-bedrock`, which holds two classes. `BedrockBackend` serves the `InvokeModel` API on the `bedrock-runtime` endpoint, and `BedrockMantleBackend` serves the `bedrock-mantle` endpoint. Each offers `fromEnv()` and `builder()`. Neither class is the one for Claude Platform on AWS.

**Dependency change.** Replace the Bedrock add-on with `anthropic-java-aws`. The base `anthropic-java` line stays, because a platform artifact is installed beside it, at the same version.

```kotlin
implementation("com.anthropic:anthropic-java:3.27.0")
implementation("com.anthropic:anthropic-java-aws:3.27.0")
```

**Code change.** The client builder receives a different object through `.backend()`:

```java
// Before
AnthropicClient oldClient = AnthropicOkHttpClient.builder()
    .backend(BedrockBackend.fromEnv())
    .build();

// After
AnthropicClient newClient = AnthropicOkHttpClient.builder()
    .backend(AwsBackend.fromEnv())
    .build();
```

**Environment change.** Set `ANTHROPIC_AWS_WORKSPACE_ID`, since `AwsBackend.fromEnv()` reads it. Region and credentials come from the AWS default region/credential chain. `AwsBackend.builder()` is the other way to create the backend.

**Status to record in the migration ticket.** `AwsBackend` is available in beta. The only other beta backend in the Java SDK is `GoogleCloudBackend`, which serves Claude Models on Google Cloud (Anthropic managed).